`IZoomVideoSDKVirtualAudioSpeaker` is a Zoom Video SDK for Linux interface that receives session audio through three callbacks. `onVirtualSpeakerMixedAudioReceived` delivers mixed audio. `onVirtualSpeakerOneWayAudioReceived` delivers per-user audio along with the `IZoomVideoSDKUser*`. `onVirtualSpeakerSharedAudioReceived` delivers share audio. Each one is passed an `AudioRawData*`, as the Zoom plugin's example class shows:

```cpp
class MySpeaker : public IZoomVideoSDKVirtualAudioSpeaker {
    void onVirtualSpeakerMixedAudioReceived(AudioRawData* data) override {
        // Process or discard audio
    }
    void onVirtualSpeakerOneWayAudioReceived(AudioRawData* data, IZoomVideoSDKUser* user) override {
        // Per-user audio
    }
    void onVirtualSpeakerSharedAudioReceived(AudioRawData* data) override {
        // Share audio
    }
};
```